**Q: My join between Compliance API effective settings and Activity Feed records on `organization_id` matches nothing. Same field name, so why?**

The two fields share a name but use different formats. The top-level `organization_id` in the effective organization settings response (`GET /v1/compliance/organizations/{org_uuid}/settings`) is the bare UUID, such as `91012d09-e48b-438e-a489-1bebfd8fa6f9`. Activity Feed, chat and project records put the `org_`-prefixed form in their `organization_id`, so a direct comparison fails.

The settings value does equal the `uuid` field in the organizations list (`GET /v1/compliance/organizations`), and that is the field you can match it with directly.